A reason to click is what a meta description (a page's short summary text) has to supply, in fewer than about 155 characters and in a human-sounding voice. Named services, a starting price such as "Tune-ups from USD 89" or availability such as "Emergency service 7 days" give that reason, while a line about "quality service and competitive pricing" does not. The standard and these example phrases are from content_rewrite.md, a reference file in the seo-ai-visibility skill of Anthropic's small-business plugin.